**`claude-runner-direct-api` policy and the `direct-api` label**

`claude-runner-direct-api` is the Kubernetes policy to apply for Claude Code self-hosted runners that register directly with Anthropic instead of through the self-hosted Agent Proxy. Those runners must also be given the policy's `direct-api` label. The underlying need under the runner egress rule, which restricts runners' outbound traffic, is to allow the Anthropic API's inbound addresses on port 443, with a hosts entry for `api.anthropic.com`. While this access is open, sessions can reach the Anthropic API without the proxy.